**Q: Where do custom slash commands live for the Claude Agent SDK? Do I register them in Python code?**

You define them as files. A custom slash command, which is a prompt template that users trigger with shorthand, is a markdown file in the project's `.claude/commands/` directory. The Claude Cookbook chief of staff example uses `.claude/commands/slash-command-test.md` for the command `/slash-command-test`.

The file has two parts. It opens with frontmatter containing two fields, name and description. The expanded prompt follows, and it can include arguments passed in the query through `$ARGUMENTS` or `$1`, `$2` and so on. In that example, the prompt tells the agent to reverse a sentence word by word.

When you set `setting_sources` in `ClaudeAgentOptions`, include `"project"` so that the commands load.